**Cookbook agents in anthropics/claude-cookbooks**

The `claude_agent_sdk` directory of the GitHub repository anthropics/claude-cookbooks holds the cookbook agents, which are production-shaped reference implementations for the Claude Agent SDK. They are located at https://github.com/anthropics/claude-cookbooks/tree/main/claude_agent_sdk. Anthropic's Agent SDK workshop, which teaches the SDK's Python API, recommends them as a starting point for building a real agent. On the workshop's list they come second, after the README and `examples/` directory of anthropics/claude-agent-sdk-python.